**Q: I reviewed and saved my educator context document, so I figure the exercise in AI Fluency for K-12 Educators is complete. Anything left?**

One step remains in this Claude Academy exercise: tagging the document to the 4Ds. Skim the finished context document, the reusable summary that gives AI context about you, and mark which of your values, concerns or goals map to each competency of the 4D Framework:

- Delegation: deciding what work humans do versus AI.
- Description: communicating effectively with AI systems.
- Discernment: critically evaluating AI's work.
- Diligence: taking responsibility for how you use AI.

The lesson's reflection then asks whether you were surprised by which competency showed up most, and what that says about your current relationship with AI.